**Reaching features ahead of the standard API**

Some Claude API features are experimental, and some model capabilities are new enough that the standard API does not include them yet. Developers get early access by sending a beta header with the request. Message threads, which let an agent continue a server-held conversation by sending just its latest messages, are reached this way: their Messages API requests carry the beta header `message-threads-2026-08-12`.